**Telling reasoning chunks from answer chunks**

*Beginner here. In the Anthropic Python SDK, how do I know whether a streamed piece is Claude's thinking or its reply, so I can print each?*

Loop over the stream's events and inspect the delta. Keep the events whose `type` is `"content_block_delta"`, then branch on `event.delta.type`. A `"thinking_delta"` holds its text in `delta.thinking`, while a `"text_delta"` holds it in `delta.text`. The request below sets `display` to `"summarized"` so that the thinking deltas carry a summary:

```python
client = anthropic.Anthropic()

with client.messages.stream(
    model="claude-opus-5-6",
    max_tokens=20000,
    thinking={"type": "adaptive", "display": "summarized"},
    messages=[
        {"role": "user", "content": "Plan a no-downtime move of a 2 TB orders table."}
    ],
) as stream:
    for event in stream:
        if event.type == "content_block_delta":
            delta = event.delta
            match delta.type:
                case "thinking_delta":
                    print(delta.thinking, end="", flush=True)
                case "text_delta":
                    print(delta.text, end="", flush=True)
```